Did a rejected attach leave the workspace half-updated? For customer-owned storage in the Enterprise Frontier Safeguards beta, where a Claude Admin API workspace update connects your own Amazon S3 bucket, look first at the error's `message`: any changes that were saved are listed there. If it lists none, the workspace is untouched whenever `error.details.error_code` holds `storage_not_attachable`, `storage_profile_mismatch`, `transcripts_storage_required`, `workspace_policy_violation`, `baa_confirmation_required`, `approval_required` or `human_review_on_with_external_storage`.